Priyanka handles software purchasing for an engineering firm. A development lead has asked her to find out whether the company can try Anthropic's tool for scanning code and proposing fixes, and whether it is a finished release.

The tool is Claude Security. Anthropic's webinar page "Claude Security: Putting Claude to Work for Defenders" described it as "in public beta for Claude Enterprise customers." That phrase answers both parts of the request as of that description: the release stage was a public beta, and the audience named was customers of Claude Enterprise.

So Priyanka's first check is whether her firm is a Claude Enterprise customer. She can also tell the development lead what Anthropic says the product does: it scans a codebase the way a security researcher would, validates each finding before it reaches the team, and generates a targeted patch to work through in Claude Code.